**Catching older sessions that woke up again**

Devon's hourly sync asks only for sessions that started since the last run. It misses a Cowork session opened on Monday and resumed on Thursday, so he has begun re-downloading everything and comparing copies.

The Claude Compliance API offers a polling filter on `GET /v1/compliance/apps/sessions/local`. The `updated_at.gte` parameter returns sessions whose last inference call is at or after the given time. It is the only `updated_at` filter, and it takes an RFC 3339 timestamp with a required UTC offset.

```bash
curl -G https://api.anthropic.com/v1/compliance/apps/sessions/local \
    --data-urlencode "updated_at.gte=2026-07-09T14:00:00Z" \
    -H 'anthropic-version: 2026-10-21' \
    -H "Authorization: Bearer $ANTHROPIC_COMPLIANCE_API_KEY"
```

Devon passes the time of his previous pass. The filter combines with the `created_at` filters and changes neither ordering nor pagination, so results still arrive by `created_at` descending. A session that becomes active later can only enter the result, never leave it.